To have each draft brief critiqued, a developer can place a toolless reviewer agent on the research analyst's roster with `multiagent: {type: "coordinator", agents: [...]}`. The critique takes place in a session thread. Because the bridge between chat and session already reads the stream on which `session.thread_created` and `agent.thread_message_sent/received` arrive, those handoff events can be shown in the live activity feed. The Chat SDK × Claude Managed Agents quickstart lists this optional extension under the name multiagent red-team pass.